**What does the Model Context Protocol do for Claude Code?**

*I'm brand new here and keep seeing "MCP" mentioned. Is Claude Code stuck with whatever abilities it came with, or can I give it more?*

You can give it more, and the Model Context Protocol (MCP) is how. The protocol allows Claude Code to connect to external services and tools through programs called MCP servers. A server provides specific tools, resources or integrations, and connecting one adds that custom functionality on top of Claude's built-in capabilities. For instance, the server mcp-atlassian allows Claude to access Confluence and Jira, and firecrawl-mcp-server adds web scraping. You can also write a server of your own, such as one that reads PDF and Word documents.